**What teams build on Zoom Team Chat: the four use-case families**

Anthropic's knowledge-work-plugins repository includes a partner-built Zoom plugin for Claude, and one of its skills, `build-zoom-team-chat-app`, is a background reference for Zoom Team Chat integrations. The skill sorts common Team Chat use cases into four categories, each with four examples: notifications, workflows, integrations and automation.

*Notifications.* The examples here are CI/CD build notifications, server monitoring alerts, scheduled reports and system health checks.

*Workflows.* Under this heading the skill places approval requests, task assignment, status updates and form submissions.

*Integrations.* This group holds LLM-powered assistants (assistants backed by a large language model), database queries, external API integration and file/image sharing.

*Automation.* The last category lists scheduled messages, auto-responses, data collection and report generation.

Some entries sound alike but sit in different categories. "Scheduled reports" is a notification use case, while "scheduled messages" and "report generation" both belong to automation. "Form submissions" is a workflow, and "data collection" is counted as automation.

The skill's version history records version 1.0 of this documentation, dated 2026-02-09, as the initial release. That release covered the core concepts of API selection, environment setup and webhooks. It also included a complete chatbot setup example, a reference for message cards and troubleshooting for common issues.